**Where Claude Code projects are available**

Claude Code projects are created and used in three places: at claude.ai/code, in the Code tab of the desktop app, and in the Claude mobile app for iOS and Android. A project is one coordinating conversation with Claude plus the threads it starts, and the feature is in public beta. The browser and the desktop app offer two starting points. You can start from scratch with the **New project** dialog, or you can start from a cloud session that's already doing the work.